Every few days, Tomasz pastes the same paragraph into Claude Code: read my recent changes, point out readability problems, and don't edit anything. He keeps that paragraph in a notes app.

Repeatedly spawning the same kind of worker with the same instructions is the cue to define a custom subagent, a specialized assistant that Claude Code can delegate to. A custom subagent can have its own prompt, tool restrictions, permission mode, hooks, and skills. It is a Markdown file with YAML frontmatter, which Tomasz can write himself or ask Claude to write:

```markdown
---
name: readability-reviewer
description: Points out readability problems. Use after writing or modifying code.
tools: Read, Grep, Glob
model: sonnet
---

You review code for readability. Explain each problem and show the current code.
```

Saved in `~/.claude/agents/`, the subagent is available in every project on his machine.